An IT administrator, Lena, types her company's own header name into Claude's **Add custom connector** dialog, enters the value, and tries to save. Claude shows an error and the save doesn't go through, although the same header works when she calls the remote MCP (Model Context Protocol) server from a script.

One cause of this rejection is an unapproved name. Anthropic reviews and approves each custom request header name before Claude sends it to a third-party server. The review exists so that connector configuration can't be used to send arbitrary header names, and Claude rejects the save when the name entered under **Custom header** isn't approved.

Lena requests approval for her header name by contacting Claude support. If her server also accepts a standard name from the dialog's list, such as `authorization`, `x-api-key`, or `x-auth-token`, she can select that, since every connector can use those.